`SESSION_MEMORY_PROMPT`, the summarization prompt in the Claude Cookbook's Python recipe "Session memory compaction", sets a length limit and a cutting order for the summary Claude writes. Each headed part stays under 500 words, with older content condensed to make room for recent content. If details must go, user corrections are kept first, then errors, then active work, then completed work.

```text
- Keep each section under 500 words; condense older content to make room for recent
- If you must cut details, preserve: user corrections > errors > active work > completed work
```